**Q: I'm writing a handler for content block deltas from the Claude Messages API, and I'd hate to miss a case. How many kinds are there?**

There are five. The union type is `RawContentBlockDelta`, and each value is one of these delta types:

1. `TextDelta`
2. `InputJSONDelta`
3. `CitationsDelta`
4. `ThinkingDelta`
5. `SignatureDelta`

The one-line definition is abbreviated as `TextDelta or InputJSONDelta or CitationsDelta or 2 more`, which makes the last two easy to overlook. Those two are `ThinkingDelta` and `SignatureDelta`, and a handler that covers all of `RawContentBlockDelta` needs branches for them as well.